# `sandbox.filesystem.allowManagedReadPathsOnly` under a merged policy

`sandbox.filesystem.allowManagedReadPathsOnly` is a Claude Code policy key that weakens `blockReadsOutsideWorkingDirectories`, the Claude Desktop on third-party (3P) key that limits reads in Code sessions. The weakening applies when `parentSettingsBehavior` is `"merge"`, the setting that layers Claude Desktop's policy values under the Claude Code policy. The key limits the block to Claude's file tools. A shell command that Claude Code recognizes as reading outside the working directories then needs approval instead of failing. Administrators who rely on the block should leave this key out of their Claude Code policy.